**MIME type for an MCP App resource: plain `text/html`?**

No. A resource for an MCP App, the interactive UI that an MCP server renders inside a Claude conversation, must have the MIME type `text/html;profile=mcp-app`. You don't need to type the string yourself. In the JavaScript MCP Apps SDK, `registerAppResource` sets it, and the SDK exports it as `RESOURCE_MIME_TYPE` from `@modelcontextprotocol/ext-apps/server`:

```js
registerAppResource(server, 'Dice view', DICE_UI, { description: 'Interactive view for roll_dice' }, async () => ({
  contents: [{
    uri: DICE_UI,
    mimeType: RESOURCE_MIME_TYPE,
    text: DICE_HTML,
    _meta: { ui: { csp: { resourceDomains: ['https://unpkg.com'] } } },
  }],
}));
```

In this example, `DICE_UI` is the URI `ui://quickstart/dice` and `DICE_HTML` is the string of HTML to render.